**Prep sheets waiting before the meeting reminder**

Having a sheet ready for every external meeting each morning takes a recurring run of /call-prep, the call preparation skill from the Sales plugin. In Claude Cowork, a rep can have it run every weekday at 7:30am, cover each external meeting on that day's calendar, and save each sheet to the matching account's calls folder under Accounts. The feature behind this is the scheduled task, created by asking Claude or by opening Scheduled in the sidebar.